# Decision guide: workload, exposure and rollout in the Kubernetes Operations example skill

The Kubernetes Operations skill is a sample file in the advanced plugin example of Anthropic's plugin-dev plugin (repository anthropics/claude-plugins-official). Its advice can be read as three decisions.

**What kind of workload is it?**
- If the application is stateless, use a Deployment, which provides rolling updates, rollback of failed deployments and replica management for scaling.
- If it is stateful, use a StatefulSet for stable network identities, persistent storage and ordered deployment and scaling.
- If it is a node-level service, such as a network plugin, monitoring agent or log collector, use a DaemonSet.

**How will it be reached?**
- Internal communication calls for a ClusterIP Service.
- External access calls for NodePort outside production and LoadBalancer in production.
- HTTP/HTTPS routing by path or by host belongs to Ingress, which also handles TLS termination and load balancing.

**How should a new version go out?**
- A standard deployment or minor update suits RollingUpdate, the default strategy, which replaces pods gradually.
- A stateful app that can't run multiple versions needs `type: Recreate`, which stops all pods and then creates new ones.
- A critical service that needs instant rollback suits blue-green, which runs two complete environments. The new version is deployed as green and tested, traffic switches to green, and blue is kept for quick rollback.
- A high-risk change that wants gradual validation suits canary. The canary version takes 10% of traffic, metrics and errors are monitored, traffic rises gradually, and the rollout is then completed or rolled back.

The skill's sample for the default strategy is:

```yaml
strategy:
  type: RollingUpdate
  rollingUpdate:
    maxSurge: 1
    maxUnavailable: 0
```